**Minimum necessary structure as the standard for a prompt**

Reliably reaching the goal with as little structure as needed is the test of a good prompt, and length or complexity is not. Under this standard, an advanced technique such as prompt chaining (splitting a task across separate prompts) gets added only if it solves a specific problem. Anthropic states this view in the final advice of its guide "Best practices for prompt engineering for 2026," dated November 10, 2025.